**How an MCP client learns whether PKCE is available**

Before authorizing, a Model Context Protocol (MCP) client needs to know that the authorization server supports PKCE, which protects authorization codes with a secret verifier-challenge pair. OAuth 2.1 and PKCE offer no discovery mechanism for this, so version 2026-07-28 of the MCP specification says clients MUST use authorization server metadata. With OAuth 2.0 Authorization Server Metadata, one missing field means no PKCE support, and the client MUST then decline to continue. The field to look for is `code_challenge_methods_supported`.